Meetings at Fatima's consulting firm often begin before the right person has joined, and she wants to know whether her Zoom bot must keep trying to get in. The comparison in the Zoom plugin, from Anthropic's knowledge-work-plugins repository, says it depends on the bot type. A Meeting SDK bot authenticates with a JWT plus an OBF token, and the owner must be present for it to join, so retry logic is required. An RTMS (Real-Time Media Streams) bot authenticates through a REST API trigger plus a webhook and has no dependency on participants. The comparison lists retry logic for it as "Not applicable (webhook-based)". If Fatima picks RTMS, her bot waits for the `meeting.rtms_started` webhook instead of retrying a join, although the plugin's RTMS example still retries its WebSocket connections and reconnects after drops.